**Claim checks that follow signature verification**

Claim validation in Sign in with Claude (beta) rejects an ID token unless four conditions hold, in addition to a valid signature:

- `aud` is your app's client ID.
- `iss` is `https://identity.anthropic.com/users`.
- `exp` is still in the future.
- `nonce` equals the random value stored when the sign-in started.

Pass the expected `iss` and `aud` to your JWT library, because many libraries check them only when given those values. The `nonce` comparison belongs in your own code.